**Features estimated without a drawing in claude-for-manufacturing**

A feature read from a STEP file comes with no tolerance that could be read off it. The claude-for-manufacturing geometry estimate contract therefore leaves such a row's `tolerance` null, flags it `unreadable_flagged` in `reading_basis`, and enters it on `unreadables`, the list of things that could not be read. That treatment belongs to path C1, a 3D file with no drawing. Where the customer supplied only text specifications and no drawing, every feature row instead carries `from_text`, and the contract calls that route path A.